**Getting more than gift counts from a pyramid prompt**

Tiers with no pipeline reality check are what tends to come back when a Claude app user simply writes "show me a gift pyramid." That result resembles the spreadsheet a development director already knows how to build. To see the 3-to-1 math, three qualified prospects behind every gift in the fundraising campaign, the prompt should ask for it. The wording that does so is a request for the "qualified prospects I'd realistically need."